In a commercial greenhouse, an agent reads humidity sensors and opens roof vents through custom tools, which are functions that the grower's software runs. The developer's handler executes every request it sees and needs a way to tell which ones should really go ahead.

On Claude Managed Agents, in a session created with async tools, each decision comes from the `evaluated_permission` value on the tool-use event:

- `allow` on an `agent.custom_tool_use` event: start the tool.
- `deny` on an `agent.custom_tool_use` event: do not run it.
- `ask` on any tool-use event, custom or not: allow or deny the call.

An `ask` is answered with a confirmation, shown here in the Python SDK:

```python
client.beta.sessions.events.send(session.id, events=[
    {"type": "user.tool_confirmation", "tool_use_id": call.id, "result": "allow"},
])
```

`result` is `"allow"` or `"deny"`. An allowed custom tool starts only once the server echoes that confirmation.